The connect-horoshop skill belongs to Store Manager for Horoshop by MakeBox, a plugin in the Claude marketplace for managing a Horoshop (Хорошоп) online store from chat. According to the listing, the skill checks that the plugin is active and that the store is connected. It also explains how to add or replace the store connection and what a connector error means.